To correct or remove something Claude has remembered, a user needs a place where all the remembered items are shown. Claude's Memory feature provides one, and every item there can be changed or deleted. The path is Settings > Your Claude, and the remembered items are listed under the heading Topics.